**Q: I manage a small development group at an agency and keep hearing about Claude Code. What does Anthropic expect teams like mine to do with it?**

Anthropic's stated purpose is software work on public systems. According to the company, Claude Code in Claude for Government Desktop lets public sector teams build and modernize the software systems that underpin public services. That description covers both creating software and updating systems that already exist. Claude Code arrived in Claude for Government Desktop in public beta on July 7, 2026, alongside Claude Cowork, and the desktop product is delivered through a FedRAMP High authorized environment.